Knowledge in Claude Opus 5.6 and Claude Sonnet 5.6 is most extensive and reliable through October 2026. For Claude Haiku 5.5 and Claude Fable 5.2 that point is June 2026, and for the deprecated Claude Opus 4.5 it is May 2025, even though that model's training data cutoff is three months later, in August 2025. The date that marks this point for each model is its reliable knowledge cutoff.